**Labeling instant outcomes in a gym booking bot**

Every tool in Amara's gym booking bot answers within a second. She would like each result to state plainly whether it succeeded, and she wonders whether doing so commits her to the machinery meant for slow jobs.

It doesn't. On the Claude API, the first `tool_result` of any tool that the application runs can carry `"status": "completed"` or `"status": "failed"`. Such a call has ended with its first result, so it doesn't need the wait tool (`wait_20261101`, which lets Claude wait for unfinished work) in `tools`.

```json
{
  "type": "tool_result",
  "tool_use_id": "toolu_01",
  "content": "The booking system rejected the request: class 18 is full.",
  "status": "failed"
}
```

`completed` equals a block with neither `status` nor `is_error`, and `failed` equals `is_error: true`. A block can't have both fields, and `failed` content must be non-empty text. The wait tool becomes mandatory once `messages` contain a running or late result.